Jonas, a marketing coordinator, asks Claude for a weekly results deck at his desk ten minutes before he leaves for a train. He wants to see how it turned out without returning to the office. His company uses unified Claude on Claude Enterprise, where chat and Cowork form one experience, and tasks there run in the cloud.

That means Jonas can start the task on desktop, step away, and check on it or pick it up from web or mobile, if his organization allows it. On the train he opens Claude on his phone and looks at the slides. Some local tools, meaning tools on his own computer, need the Claude desktop app open on that computer.

Unified Claude is not yet offered to organizations using zero data retention for Claude Code, the HIPAA-ready configuration, or customer-managed encryption keys.